A screen share in the Zoom Video SDK for Web renders into either a video element or a canvas element, and the app has to find out which one applies before it sends or views a share. The sender passes the chosen element to `stream.startShareScreen(element)` and ends the share like this:

```javascript
await stream.stopShareScreen();
```

The choice is made by a check on the media stream that selects video when true and canvas otherwise: `stream.isStartShareScreenWithVideoElement()`.